**Building an alert on Claude API cache diagnostics. Can I treat every `cache_miss_reason.type` as a located bug?**

No, sort the values into two groups. Cache diagnostics is the opt-in, server-side comparison of a request with the previous one, available on the platforms that have it. When it finds a divergence on a later turn, `diagnostics.cache_miss_reason.type` names the place: the model, the system prompt, the tools or the message history. Those results tell you which part of your request to inspect. The values `previous_message_not_found` and `unavailable` are different, because they mean that no comparison was made at all. They don't locate a change in your prompt, and they don't clear it either, so report them separately as "not compared."